**Looking for exact tool names: which TinyFish tools cover searching, fetching and running automations, and which handle runs and batches?**

In the TinyFish plugin for Claude, search and fetch are exposed as `search` and `fetch_content`. Web automation has two tools, `run_web_automation` and `run_web_automation_async`. Runs are managed with `get_run`, `list_runs`, and `cancel_run`, while batches are handled by `batch_status` and `batch_cancel`. All nine names appear in the tool list on TinyFish's Claude marketplace page, next to separate tools for monitors, browser sessions, and usage.